At a marketing agency on Claude's Team plan, Jin keeps a client's brand guidelines in a classic project. The copywriters should be able to ask Claude questions there without changing anything, while his co-lead Rosa needs to keep the material current.

A shared Claude project has two permission levels, chosen for each member after clicking "Share project."

"Can view" fits the copywriters. They see the project's contents, knowledge and instructions and can chat within it, but they cannot edit it.

"Can edit" fits Rosa. She can modify the project instructions and knowledge, update member settings and actively contribute. On Enterprise plans this level can also add project tags.

Sharing requires a Team or Enterprise plan whose admin has not turned off project sharing.